A citations-enabled response from the Claude API might consist of several text blocks instead of one. Each of those blocks can hold a claim that Claude makes, along with a list of citations, which are references to the document locations supporting that claim. Code that reads such a response should go through all the text blocks to collect the full answer and its sources.